**Working against an API that doesn't exist yet**

A frontend, client or demo sometimes depends on an API that hasn't been built or can't yet be reached. Other teams may also need to start building against an API ahead of its shipping. In either situation, or when the agent is simply asked to mock an API, the Postman plugin listed in the Claude plugin marketplace has a matching component, and it is named `api-mocking`.